`ant apply` is the Anthropic CLI command that syncs Claude Managed Agents agents and environments from version-controlled files, and it is the recommended way to manage them. In this arrangement the CLI owns the control plane, meaning create and update operations. Application code owns the data plane, meaning sessions that run with the stored agent ID. Creating agents or environments in code, for example with the Python SDK's `client.beta.agents.create`, is for cases where provisioning must be programmatic.